**One of our internal services identifies callers from the session metadata it sees in headers. We give the `developer` role out pretty freely, and we run our own authorization service. What changes with self-hosted Claude Managed Agents 0.20.0?**

Tighten that role first. On 0.20.0, someone with the `developer` role can set session metadata so as to pose as another person. Any service that trusts this metadata, whether it arrives in headers or in agent tokens, is exposed, so only people you trust should hold `developer`.

Your authorization service needs work too. Update its rules along with your settings. If you don't, either the server fails to start or the rules permit more than you meant them to.